The memo template in `diligence-issue-extraction`, a skill in Anthropic's claude-for-legal corporate-legal plugin, starts with a work-product header whose form depends on the user's role. Beneath it sits a notice about the virtual data room (VDR) materials behind the memo:

```markdown
> This output is derived from VDR materials that are privileged, confidential, or both. It inherits the source's privilege and confidentiality status — distribution beyond the privilege circle can waive privilege. Store with the matter's privileged files and make distribution decisions deliberately.
```